Choosing which models stand behind a refused Claude Fable 5.2 request is possible with server-side refusal fallbacks, which are in beta. In the Claude Java SDK each chosen model becomes a `BetaFallbackParam`, and the list goes on the beta request builder together with the required header:

```java
MessageCreateParams.builder()  // com.anthropic.models.beta.messages
    .model("claude-fable-5-2")
    .maxTokens(16000L)
    .addUserMessage("Hello")
    .fallbacksOfFallbackParams(List.of(
        BetaFallbackParam.builder().model(Model.CLAUDE_OPUS_4_8).build()))
    .addBeta(AnthropicBeta.SERVER_SIDE_FALLBACK_2026_07_01)
    .build();
```

A developer with no wish to name models keeps the `.addBeta(...)` line and replaces `.fallbacksOfFallbackParams(...)` with `.fallbacksDefault()`.